Seeing `model_does_not_support_mid_conversation_system` in a Claude Managed Agents response points to the agent's primary model. This validation error means that a `system.message` event, sent to append system-level context during a session, was rejected because that model lacks support for it. Claude Sonnet 5 triggers the error. Claude Sonnet 5.5 and later are on the supported list, so an agent with one of those as its primary model passes this check.